**I passed `server_timeout_minutes: 10` thinking any number of minutes would do. What range does the Claude API actually take?**

The field takes an integer from 15 to 60, so 10 is out of range. It controls the server timeout, which is how long the Claude API works on one request. The default is 60 minutes, and the field can only shorten it. Place it at the top level of the request body and send the beta header `resumption-2026-10-08`:

```json
{
  "server_timeout_minutes": 15
}
```

That snippet shows only the one field. If you use Resumable Messages (beta) to continue a stopped turn, the resuming request is allowed to set a different `server_timeout_minutes` value than the earlier request did.